The screen reader mode confirmation line is the first line Claude Code prints when that mode, its plain linear-text interface, is on. It names the method that enabled the mode and takes one of three forms:

```
[Screen Reader Mode: on via flag]
[Screen Reader Mode: on via env]
[Screen Reader Mode: on via settings]
```

These correspond to the `--ax-screen-reader` flag, the `CLAUDE_AX_SCREEN_READER` environment variable, and the `axScreenReader` setting.